**The `mcp-server-dev` plugin for Claude Code**

`mcp-server-dev` is an official plugin that lets Claude scaffold a Model Context Protocol (MCP) server for you. To install it from a terminal, run `claude` and paste this at the Claude Code prompt:

```
/plugin install mcp-server-dev@claude-plugins-official
```

A panel opens. Selecting **Install for you (user scope)** installs the plugin for all your projects. The message `Plugin is now active.` marks the end of the install.